# Citation tiers in the aia-generation skill

Anthropic's claude-for-legal repository includes an AI governance plugin, `ai-governance-legal`, whose `aia-generation` skill drafts AI impact assessments (AIAs). The skill instructs Claude to tag every citation in an assessment with its source, whether the citation is to regulatory text, a delegated act, guidance or a standard. Citations drawn from the model's own knowledge do not share one blanket "verify" label. Each receives one of three tiers.

**`[settled]`** covers stable, well-known statutory and regulatory references that are unlikely to have changed. The skill's examples are GDPR Art. 22 as a concept and the existence of Regulation (EU) 2024/1689 as the EU AI Act. A settled citation still needs verification before anyone certifies the assessment, but it ranks lower in priority.

**`[verify]`** applies to citations that are real but should be checked. This tier takes in specific delegated or implementing acts, regulator guidance, NYC DCWP rules, Colorado AI Act provisions, harmonized standards, effective dates, EEOC guidance, and anything post-2023.

**`[verify-pinpoint]`** is for pinpoint citations, meaning references to a specific numbered part of a law: EU AI Act article numbers, annex references, Colorado AI Act subsections, NYC LL 144 rule sections and sub-paragraph letters. According to the skill, these carry the highest fabrication risk and should always be verified against a primary source.

The EU AI Act shows how one law can fall into different tiers. That the Act exists as Regulation (EU) 2024/1689 is `[settled]`. A cite to one of its article numbers is `[verify-pinpoint]`, and the skill adds a specific warning: the Act's article numbers shifted during consolidation, so every pinpoint cite to it should be verified against the Official Journal text.